**Which optional headers can go with a token count?**

A token-counting call to the Claude API can carry up to three optional header parameters, all of them strings. None of the three is marked as required, so a request to `POST /v1/messages/count_tokens` may include any of them or leave them out. Their exact names, all starting with the `anthropic-` prefix, are `anthropic-workspace-id`, `anthropic-user-profile-id`, and `anthropic-version`.